A team lead, Oluwaseun, is writing a one-page note for colleagues who will manage infrastructure from Claude Code. He needs to list what they can type, and someone has asked whether any of those actions might start without being called.

The Turf plugin, a self-hosted infrastructure-as-code tool built on OpenTofu, includes three commands:

```
/turf:up
/turf:destroy
/turf:guide
```

The first deploys or updates the infrastructure in a configuration directory. The second tears down all infrastructure a configuration directory manages. The third is a hands-on walkthrough of Turf on real examples, one use case at a time.

On his colleague's question, the Claude marketplace listing attaches the same condition to each of the three: it runs only when the user types it.